# Test Procedure: Do XML Tags Improve Your Claude Prompt?

**Background.** XML tags are angle-bracket labels such as `<new_policy>` that show Claude what each part of a prompt is. They are meant for prompts with several parts, so this procedure for Claude Platform developers needs a prompt with at least two, for instance your instructions plus a document.

**Procedure**

1. Send the prompt to Claude with no tags, and save the reply.
2. Wrap every part in a tag whose name says what that part is. Change nothing else in the prompt.
3. Fill in the same text as before and send the tagged prompt.
4. Compare the two replies, looking for signs that Claude mixed up any parts. Summarizing the wrong document is a typical sign.

**If both replies are clean.** Claude may keep the parts straight with tags and without them. In that case, try again with parts that are easier to confuse. Two versions of the same document make a good test, such as a shop's old returns policy and its new one in a single prompt.

**How far to trust the result.** Claude's replies vary, which makes one comparison of a tagged and an untagged prompt only a starting point. To test the prompt many times, use an eval. An eval is a test that measures Claude's replies against goals you set. For the returns policy prompt, a goal could be that the summary covers the new policy only. The Introduction to evals course on Claude Academy shows how to do this.